# Four wrong assumptions about `ant apply`

`ant apply`, available in `ant` CLI 1.30.0 or later, creates and updates Claude API resources such as agents, environments and deployments from files in a repository.

**"It will recognize my existing agent."** Management is limited to resources listed in the lockfile, `claude-lock.json`. A file describing an agent made in the Claude Console or by `ant beta:agents create` yields a duplicate when applied. The exception is a Console download through **Export as code**, which includes a lockfile of its own, so applying it updates the resources built there.

**"Removing a line resets the setting."** A deleted field is cleared when the API allows that field to be cleared. Otherwise its current value remains, as does the value of any field that the file never set.

**"Every file in the directory gets applied."** Files with no inferable kind, including READMEs and CI configuration, are skipped during a directory walk. Naming one on the command line changes this: Markdown is taken as an agent, and YAML or JSON produces an error.

**"A path always points at a resource."** Under an agent's `tools`, a path or glob names YAML or JSON files whose contents are inserted into the list at that spot. The entry `- ./tools/get_ci_status.json` in `agents/reviewer.md` pulls in this tool:

```json agents/tools/get_ci_status.json
{
  "type": "custom",
  "name": "get_ci_status",
  "description": "Get the CI status of a pull request",
  "input_schema": {
    "type": "object",
    "properties": {
      "pull_request": {"type": "integer", "description": "Pull request number"}
    },
    "required": ["pull_request"]
  }
}
```

A file may hold one tool or a list. Keep such files in a subdirectory like `agents/tools/`, since the command won't insert a file that it would also read as an agent.